HIPAA eligibility is one of the data handling properties listed for Claude Platform features, next to zero data retention. For the beta product that lets developers define versioned agents and run them in sessions, the answer is that it is not eligible, and no sub-feature of it is exempt from that answer. This product is Claude Managed Agents, and the HIPAA ineligibility covers every part of it.